`speed: "fast"` is the request setting for fast mode, and it is a common cause of 400 errors on retries made by client-side fallback. That beta Claude Platform SDK middleware retries a refused request on listed fallback models and sends the original settings along, which the fallback model might not accept. As with any field that such an error names, `speed` can be given another value on the fallback entry (the model's item in the list), or `null` to remove it.